**Where `2026-10-21` and `agent-memory-2026-07-22` go when redacting a memory version**

The values `2026-10-21` and `agent-memory-2026-07-22` appear in a Claude API call that redacts a memory version, which is one recorded change to a memory. The date belongs in `anthropic-version`, a string header. The second value belongs in `anthropic-beta`, whose type is an array of AnthropicBeta values.

```
anthropic-version: 2026-10-21
anthropic-beta: agent-memory-2026-07-22
```

A workspace ID can also be supplied as a string through `anthropic-workspace-id`. All three headers are optional on the beta endpoint that receives them, Redact a Memory Version.